A support engineer gets a ticket saying that setup of the Windows sandbox ended in an error. She needs to know what state the machine is in.

In Anthropic Sandbox Runtime (srt) on Windows (alpha), the error name tells her about the profile grant, which makes a user's tool directories readable to sandboxed commands. `profile_grant_failed` means it failed or timed out: the sandbox account and network filters are installed, and the grant is recorded as incomplete. The next `initialize()`, another install or `grantWindowsProfileRead()` finishes it, and `forgetWindowsProfileRead()` stops it instead.

Two other errors mean the grant was not attempted. `profile_grant_blocked_by_session` is thrown when sandbox sessions or commands are running, and `profile_operation_in_progress` when another profile operation is. In both cases the account and filters are installed, nothing was written, and a grant made earlier is still the current one.